# Reading a trace from a Managed Agents work item, span by span

Suppose a Python environment worker, built on the Anthropic SDK, handles a work item in a Managed Agents self-hosted sandbox. It runs two tools and sends their results. This walkthrough explains what the OpenTelemetry trace holds.

Start at `anthropic.environment.work`. The worker opens exactly one such span per work item, so ten work items give ten of them. The Python, TypeScript, and Go SDKs all include this behavior.

Below it are the two tool spans. They originate in the SDK, since the sandbox is what runs the tools. If they are absent, ask two questions. Was SDK tracing configured in the process that runs the worker? Can traffic leave the sandbox for the observability platform or OpenTelemetry Collector? Both conditions are required.

The same group holds a span for each request that the worker sent. Expand one that carried a tool result, and the Claude API's span for that request is nested inside it.

That pair is easy to misread, because a request's SDK span and API span have the same name. One request was sent, and two systems recorded it. The span kind or `service.name` tells you which record came from where.

A real overlap arises when another library traces the Anthropic SDK as well. Keep one and turn off the other. To turn off the SDK's spans for a single Python client:

```python
quiet_client = Anthropic(open_telemetry=False)
```

Managed Agents tracing is available for all models on the Claude API, Claude Platform on AWS, and Claude Models on Google Cloud (Anthropic managed).